The `/brand-voice:generate-guidelines` command in Tribe AI's Brand Voice plugin for Claude Cowork opens with a mandatory first step: before reading sources or processing arguments, Claude is to check whether the user has a working folder selected for the session. With no folder, the command tells Claude to stop and warn the user, beginning: "You don't have a working folder selected. Without one, I can't save guidelines to a file — they'll only exist in this conversation and won't persist to future sessions." Claude is to ask the user to select a folder and re-run, or to say they want to proceed anyway, then wait for confirmation.